A student hosts his domain on a machine at home, where the name resolves to an address on his private network. The verification file loads on his laptop, yet publishing his MCP server fails at login.

HTTP verification for the official MCP Registry (in preview) needs `/.well-known/mcp-registry-auth` to be reachable at a public address. Addresses that resolve to loopback, private, link-local or carrier-grade NAT ranges are refused by design, so he must host the file somewhere publicly reachable before running `mcp-publisher login http`.

Once he moves it, his DNS records deserve a look too. An `AAAA` record, which holds a domain's IPv6 address, is a usual cause of failure when it points at an address that is not reachable. Verification fails if none of the domain's public addresses can be reached, even when IPv4 works in a browser.